**How to add an Anthropic-issued grant to a custom role in Claude Enterprise**

A grant is a program that Anthropic issues to your organization after approving its application. These steps give members access to one on a Claude Enterprise plan by adding it to a role of your own.

**Before you start**

- Your organization must already hold the grant.
- You must be an Owner or Primary Owner, because only they can assign grants.
- Each person who should get access needs the role type "Custom" on the Members page. Custom roles don't cover Owners and Admins who keep their built-in role.

**Assign the grant**

1. On claude.ai or in the Claude Desktop app, go to Organization settings > Roles.
2. Select "Add role" to create a role. To change an existing one, open the three-dot menu at the end of its row and select "Edit role."
3. On the Details tab, enter a Role name. Under Groups, pick the groups whose members should have access.
4. Open the Models tab and scroll to the Grants section.
5. Check the box for every grant that this role should have, then select "Save."

If the boxes in step 5 are grey, hover over one. The message "Only organization owners can change which grants this role has." means that an Owner or Primary Owner has to make the change.

**Confirm the result**

1. Open Organization settings > Grants. The section for your grant lists its requirements. These depend on the grant, and data retention or a member cap are examples.
2. Open Organization settings > Roles. The role shows "Grant role."